**Zoom's unsplash-chatbot is just an image-search demo, so there's nothing in it for a bot that doesn't deal with photos, right?**

That undersells it. The project is an image search bot built on the Unsplash API, but the sample selection guide in the Team Chat reference of the partner-built Zoom plugin for Claude recommends it for more general needs. The guide says to choose `unsplash-chatbot` if you need to integrate external APIs, if you want database patterns, or if you need user preference storage. A Team Chat bot that calls a third-party service and remembers each user's settings fits those criteria. The repository is https://github.com/zoom/unsplash-chatbot.